With the CMS Coverage connector, Claude users can search, retrieve and monitor Medicare Part B coverage policies. These policies determine whether Medicare will pay for an item or service, and under what circumstances, across the United States. They apply to medical services, procedures, durable medical equipment (DME), laboratory tests and injectable drugs administered in medical settings. Part D prescription drug formularies and Part A inpatient hospital coverage are outside the connector's scope.